**Claude Code in VS Code opens a diff tab when it wants to edit a file. I'd prefer to look at the change where I approve it. Possible?**

Turn off the Open Diff Before Edit setting. Claude Code 2.1.361 (January 6, 2027) added that setting for the new look in VS Code. With it off, you review Claude's edits in the permission request, the prompt that asks you to allow the change, instead of in a diff tab. Leave it on if you prefer reading each proposed edit in a diff tab. Two conditions apply: the setting belongs to Claude Code in VS Code, and it was added for the new look.